If a self-hosted Claude Managed Agents server won't start after you add a request header for its model calls, check the quoting. YAML doesn't read a bare `true` or `0042` as text, and the server rejects such a value, so write `"true"` or `"0042"`. The quoting rule covers fixed values. A value that identifies the call or its session follows the pattern `{ from: <source> }`, as in `{ from: session_id }`. Both kinds live in the map `inference.headers`.